At the closing bell, a stock-club newsletter tool fires 25 Claude API calls at once, one per company on its watch list. Suppose its limit is 60 requests per minute (RPM). Twenty-five is far below sixty, yet several calls come back with rate limit errors, and the developer suspects a bug in his counting.

His count is fine. Claude API rate limits may be enforced over shorter time intervals than the stated one; a rate of 60 RPM might be enforced as 1 request per second. A short burst can therefore exceed the limit even when the total for the minute stays under it.

The remedy is to spread the calls out. Sending the 25 requests about one second apart fits the example rate and still finishes in under half a minute. His organization's actual limits are listed at `platform.claude.com/spending/rate-limits` in the Claude Console.